**I'm new to the compliance feed. When the Claude Meetings assistant sends out its notes after a call, can I see where they went and how many people got them?**

Yes. The `meeting_notes_distributed` activity returned by `GET /v1/compliance/activities` has three fields for this. `destination` says where the notes were sent, with the values `email` and `unspecified`. `visibility` says who the notes were addressed to: `owner_only`, `recipients` or `unspecified`. `recipient_count` is a number giving how many people the notes were sent to.

Handle `recipient_count` with care in your parser, since it is optional and can be null. `destination` and `visibility` are not marked optional. Whether the notes actually went out is reported separately, in the same record's `outcome` field.